**Questions and answers on pwiz-ai and the MacCoss Lab**

*What is pwiz-ai?*
It is the repository that holds all of the AI context for Skyline, the open source protein analysis software maintained by principal developer Brendan MacLean at the University of Washington's MacCoss Lab. MacLean built it for his work with Claude Code.

*Why is it separate from Skyline's code?*
MacLean keeps it apart because context grows at a different speed than code and applies to all branches and time points. Anthropic's article on his work notes that keeping context in the same repository is a valid alternative.

*Can Claude work across those branches?*
The article says that it can, given sufficient context and direction. It draws the comparison with engineers, who can move across branches and time points once they are knowledgeable enough about a codebase.

*Who does the context belong to?*
In the article's account, it belongs to the project and not to any single contributor, and it outlasts everyone who built it. The pwiz-ai repository is an open source artifact in its own right.

*Why does the article single out open source projects?*
It argues that a maintained context layer weighs more for them. An open source project lacks an onboarding budget, remembers only what someone has written down, and cannot count on any contributor still being there next year.

*Is there a link between the lab and Anthropic?*
The article mentions several. MacLean is a Claude Developer Ambassador, his lab is part of the Claude for Open Source program, and Anthropic co-founder Dario Amodei was previously a member of the MacCoss Lab.